`Pending`, on a new pod in a stalled Helm rollout of a Claude Enterprise MCP tunnel, calls for checking that the cluster has room for the pod that a rollout adds. `Running` without being Ready calls for two checks: whether the tunnel client never connects, and whether the tunnel is at capacity. A status that has no specific fix is handled with this command:

```bash
kubectl -n mcp-tunnel describe pod <pod>
```

Correct what the output names, then apply the change.